`usage.active_seconds` on a Claude Managed Agents (beta) session is the cumulative time during which at least one thread was running, and the session's runtime cost is priced on this duration. When concurrent threads overlap, the shared time counts once. Do not confuse it with the `active_seconds` in the session's `stats` object, which adds up each thread's own active time.

```json
{
  "usage": {
    "active_seconds": 342.5
  }
}
```